**Q: `ant auth status` shows no login while I'm setting up the OpenShell quickstart for Claude Managed Agents. I can just add my API key to the `.env` file and the CLI will pick it up, yes?**

No, the `ant` CLI does not read `.env`, so a key placed there will not give it a login. In the NVIDIA OpenShell quickstart in anthropics/claude-quickstarts, a user with no login has two options: run `ant auth login`, or export `ANTHROPIC_API_KEY`. The host check is satisfied when `ant auth status` shows a login. The quickstart does use `.env`, but for a different credential: the environment key, which you mint in the Console and paste in as `ANTHROPIC_ENVIRONMENT_KEY`.